# Image results through the MCP connector: before and after December 18, 2026

The Model Context Protocol (MCP) connector is used by developers who connect to remote MCP servers directly from Anthropic's Messages API. A tool on one of those servers returns a result, and that result can contain an image. On December 18, 2026, Anthropic's Claude changelog announced a beta change in how the connector handles such images.

| | Before the change | With the beta |
|---|---|---|
| What the remote tool returns | A result containing an image | A result containing an image |
| What reaches Claude | A line of text saying that the tool had returned an image | The actual image |
| Can Claude see the image? | No | Yes |

The difference lies in what the connector hands on. Under the earlier behavior, Claude learned that an image existed and received none of its content. In the beta, the MCP connector passes the image from the tool's result to Claude.

Anthropic illustrated the announcement with a diagram of a chart image traveling from a remote MCP server through the MCP connector to Claude. A chart shows the contrast clearly: previously Claude got one line of text reporting an image, and in the beta it gets the chart itself.

Two conditions limit the scope. The feature was announced as a beta, and it is for API accounts, specifically developers who connect to remote MCP servers directly from the Messages API.